`id` and `version` tell an `agent_with_overrides` object which agent it builds on in Claude Managed Agents (beta). The `id` names the base agent. The `version` is optional, and leaving it out applies the overrides to the agent's latest version. Both values are reported in the create response as `agent.id` and `agent.version`, still pointing at the base agent and version, which makes the session traceable. This Python value applies an override on top of version 1:

```python
agent={
    "type": "agent_with_overrides",
    "id": agent.id,
    "version": 1,
    "model": {"id": "claude-opus-5-6"},
}
```